**Q: New to the Claude sidebar in Google Sheets. How do I switch models, get it to look things up online, and add a connector?**

Two of those happen in the sidebar and one doesn't. Claude for Google Workspace (in beta for Docs, Sheets, and Slides) has a model picker where you choose the Claude model for the conversation. For online lookups, turn on the "Search the web" toggle, which is off by default.

Connectors that your organization has enabled in Claude are listed in the + menu of the sidebar. You can't add a new one from there: add new connectors at claude.ai. If a model or connector seems to be missing, keep in mind that Claude admins control which ones are available to members, and the sidebar inherits those settings.